# The Six-Step Breach Sequence for MCP Tunnels, Read as Three Phases

When the tunnel token, TLS keys or proxy host of an MCP tunnel on Claude Platform (a research preview feature) may be compromised, the response has six steps. Grouping them into three phases makes the order easier to remember. Claude Enterprise has a separate procedure for responding to a compromised MCP tunnel, so Enterprise administrators follow those steps instead.

## Phase 1: Halt

Stopping the tunnel stack comes before anything else. The command depends on the deployment method.

Helm:

```bash
helm uninstall mcp-tunnel -n mcp-tunnel
```

Docker Compose:

```bash
docker compose down --timeout 0
```

The `--timeout 0` flag is part of the breach command. An ordinary Compose teardown omits it.

## Phase 2: Disconnect

Two steps cut the remaining ties to the old tunnel. First, detach the upstream MCP servers, meaning the servers that sit behind the tunnel. Take them out of any Managed Agent sessions that use them, and stop sending their URLs in the `mcp_servers` block of Messages API requests.

Second, archive the tunnel, either from the **MCP tunnels** list in the Claude Console or over the API. Archiving has two effects: the tunnel token becomes invalid and the domain is detached.

## Phase 3: Recover

The last three steps lead back to service:

1. Tell Anthropic support about the suspected compromise.
2. Provision a fresh tunnel, and rotate any OAuth tokens that the affected MCP servers issued.
3. Read the proxy, cloudflared and MCP server logs covering the window of suspected compromise.

Provisioning the replacement tunnel and bringing it online are separate moments. The log review falls between them, so the new tunnel waits until that inspection is done.